**`prefix_mismatch_behavior` as an opt-in**

Setting `prefix_mismatch_behavior` on a Claude API request opts that request in to enforcement of the preserved-thinking check, which tests whether replayed `thinking` blocks still match their conversation. The opt-in matters on models such as Claude Fable 5.1 and Claude Opus 5.5, where a failing request with the field unset might or might not get a 400. The guidance is to go append-only (never changing what was already sent) or to set the field. Code that does neither should handle both the 400 and the no-error case.